BM25 (Best Match 25), a keyword search algorithm for RAG (retrieval-augmented generation) pipelines, treats rare terms as much more important for relevance than common words like "a" or "the". The Claude Academy course "Claude with Amazon Bedrock" illustrates this with the query "a INC-2023-Q4-011". The term "a" has frequency 5 and gets low importance, while "INC-2023-Q4-011" has frequency 1 and gets high importance.